Two partners in a roofing firm disagree about how to score their ads. One counts the price of each enquiry, the other cares only about signed work, and their nephew suggests dividing revenue by spend.

The ad-manager skill in Anthropic's Small Business plugin sorts these three measures in its diagnostics reference, each with a condition attached.

Cost per result is "the working number," but it is only meaningful if the result is defined the same way across campaigns. A campaign counting form fills cannot be compared fairly with one counting something else. Cost per closed job is "the number that matters," yet it needs data from a CRM (the system that holds customer and deal records) and is often unavailable. Return on spend, which is revenue divided by spend, applies only to commerce with reliable purchase tracking, so the nephew's measure holds only if the roofers meet that condition.